A project manager wants the key facts of a draft trial, such as its design, how many people it will enroll and whether it follows the drug or device route, without scrolling through a long document. The clinical-trial-protocol skill in the anthropics/healthcare repository produces a small file for this in Step 2 (Protocol Foundation): `waypoints/02_protocol_metadata.json`, about 1KB. It opens with these fields:

```json
{
  "intervention_id": "[from metadata]",
  "intervention_name": "[from metadata]",
  "protocol_version": "1.0 Draft",
  "protocol_date": "[current date]",
  "study_design": "[from Step 1]",
  "enrollment_target": "[from Step 1]",
  "primary_endpoint": "[generated in Section 4]",
  "duration_months": "[from Step 1 or generated]",
  "regulatory_pathway": "[IDE or IND]"
}
```

The bracketed text shows where each value comes from. The version is fixed at "1.0 Draft". The regulatory pathway is IDE for medical devices or IND for drugs. Status fields and notes follow in the same file.